# Worked example: from a digest line to the full `oncall-handoff` report

The weekly digest in the `oncall-handoff` template, from Anthropic's claude-tag-oncall plugin, is a one-screen summary for a broad audience, grouped by service. Between a header of totals (pages, high-urgency pages, incidents, open items) and a closing line with carried-forward and resolved counts and the full report's link, the template shows these sample lines:

```
- **checkout-api** — 1 incident (SEV2, 42 min, ~2.7k failed checkouts, fixed by rollback
  <link>). 6 pages, 2 actionable. Open: retry budget change <link>.
- **payments-worker** — 0 incidents. 9 pages, 0 actionable, so proposing a threshold change <link>.
- **search-svc** — quiet.
```

**checkout-api.** In the full report this incident becomes a block headed by date, short title, severity, start-to-mitigated time with timezone, and links. *What happened* is one plain sentence ahead of any metric or monitor name. *Impact* holds the ~2.7k failed checkouts with their window, the percentage and who noticed first. *Cause and fix* gives the confirmed cause with an evidence link and the rollback, noting whether the fix is temporary; an unconfirmed cause would read "undiagnosed, contained by `<action>`". *Watch for* links the metric or query that would show a recurrence. If the explanation involved more than two systems, Claude would also post a boxes-and-arrows flow diagram (what broke, what it hit, what the user saw, what recovered it) as a separate message with a one-line caption.

**payments-worker.** "0 actionable" means that no human did anything beyond acknowledging. The full report's alerts table has the columns Alert, Count, Actionable? (yes / no / once) and Verdict. It lists the handful of monitors behind most fires and aggregates the others in one line. Each row links the Slack thread that handled the alert, and the incident channel if one exists.